An auditor's program that needs a record of activity in a company's Claude organization should call the Compliance API. How far that program can look depends on the organization type. Activity records are readable in both Claude Console organizations (for building with the Claude API) and Claude Enterprise organizations (for apps like claude.ai). Reading chats and files in addition is a Claude Enterprise capability. On the Console side there is a timing condition: the Console Admin API key must have been created after the Compliance API was enabled.